**Expected or not? A decision guide for Claude Code 2.1.281**

Some things look different after an update to Claude Code 2.1.281. Each case below describes a situation and how to judge it against the changes in that release.

**The Fast mode switch is absent in a cloud session.** The 2.1.281 changelog added this switch to the composer's model menu in Claude Code on the web. Check two things: whether the plan includes fast mode, and whether the selected model supports it. The switch is shown when both are true.

**An MCP resource no longer appears in @-mention suggestions.** Find out whether it is an MCP Apps UI resource. If so, the absence is intended, since the release made the resource list tool and @-mention suggestions skip that kind. Reading the resource by URI still works.

**A hook's detail screen does not name settings.json.** This can be correct. The `/hooks` detail screen stopped pointing at settings.json in every case, and it states the kind of hook and the place to change it. Edit the hook in the place it names.

**A project has an AGENTS.md file and the session runs through a cloud provider.** AGENTS.md support was changed in 2.1.281 to work on Amazon Bedrock, Google Vertex AI and Microsoft Foundry as well. It also covers LLM gateways and sessions with telemetry disabled, so none of these setups rules the support out.